# The chart index in the initiating-coverage skill

Anthropic's financial-services repository on GitHub includes an equity-research plugin with a skill called initiating-coverage. Task 4 of that skill, Chart Generation, produces 25–35 charts for an equity research report. In Step 5 of the task, Claude is told to run a Python function, `create_chart_index()`, which writes a plain text file named `chart_index.txt`. The file opens with a header and then the mandatory list:

```python
with open('chart_index.txt', 'w') as f:
    f.write("CHART INDEX FOR [COMPANY] EQUITY RESEARCH REPORT\n")
    f.write("=" * 60 + "\n\n")

    f.write("4 MANDATORY CHARTS (Must be present):\n")
    f.write("- chart_03: Revenue by Product (Stacked Area) ⭐\n")
    f.write("- chart_04: Revenue by Geography (Stacked Bar) ⭐\n")
    f.write("- chart_28: DCF Sensitivity (Heatmap) ⭐\n")
    f.write("- chart_32: Valuation Football Field ⭐\n\n")
```

Three tiers appear in the index: 4 mandatory charts, 25 required charts and 10 optional charts. The first two tiers overlap. Each mandatory chart also sits in the required list with a `[MANDATORY]` tag, so the four are part of the 25 and do not add to it. Two of them break down revenue, and two concern valuation: the sensitivity heatmap for the discounted cash flow (DCF) analysis and the football field, a horizontal bar chart of valuation ranges.

Chart numbers are not contiguous by tier. The required charts take numbers 01–18 and 28–34. The optional charts fill 19–27 and also take 35. Adding any optional chart moves the total from 25 into the 26–35 range.

The index closes with a note about the next stage. It says that Task 5 will embed all charts created, between 25 and 35, throughout the report for visual density, at one chart every 200–300 words.